Letting Claude judge, one request at a time, whether reasoning should come before the answer is a matter of thinking type on the Claude API. The value for it is `adaptive`. It is a mistake to list that value beside effort levels such as `high`: effort describes how many tokens go into the whole response, whereas `adaptive` names a kind of thinking, the work Claude does ahead of its answer.